A consultant taking over a dental group's phone system wants to see how the Zoom Phone account is configured before she changes anything. She plans one read-only API call and needs the permission for it.

The endpoint is List an account's Zoom Phone settings. It appears in the granular-scopes reference of the Zoom plugin in Anthropic's knowledge-work-plugins repository, a file at `skills/oauth/references/granular-scopes.md` that maps Zoom API endpoints to granular OAuth scopes, the permission strings listed for each endpoint. According to the reference, listing an account's Zoom Phone settings uses one of two scopes:

```
phone:read:list_account_settings:admin
phone:read:list_account_settings:master
```

Both rows are in the Accounts table under the Zoom Phone heading. No unsuffixed form is listed for this endpoint, so the scope she writes down ends in either `:admin` or `:master`.